A genealogy website turns scanned family letters into short summaries, and its developer added an admin checkbox labeled "skip the reasoning step." While preparing to switch to Claude Sonnet 5.6 (`claude-sonnet-5-6`) on the Messages API, she asks which value the checkbox should send.

No value will do it. Thinking can't be disabled on Claude Sonnet 5.6. This is a breaking change, one that can make a request fail or break the code that handles its response. Claude Sonnet 5.6 accepts only adaptive thinking, in which the model itself determines when and how much to think, and a request that turns thinking off returns a 400 `invalid_request_error`.

She can send `thinking: {"type": "adaptive"}` or omit the field. To minimize thinking, the checkbox can set `output_config.effort` to `"low"`, a level at which Claude Sonnet 5.6 thinks less and also checks its work less.